# Work estimate: what our team must build for a QA agent

We are scoping an agent on the Claude Messages API that reproduces bugs, patches them and files tickets. Every tool below is a client tool, meaning our application executes each call. The estimate depends on whether we also author the schema.

**Ticket filing (custom tool).** This is the item where we own everything. We write the schema and the description, parse the `tool_use` blocks in which Claude requests a call, run the call, format the `tool_result` reply and handle errors.

**Anthropic-schema tools.** Anthropic supplies these schemas, so we budget for execution and returning results:

- *Browser use tool.* Claude navigates, reads and interacts with webpages in our own browser environment. It covers reproducing bugs in the web app.
- *Computer use tool.* Claude takes screenshots and controls the mouse and keyboard in a desktop environment. It covers the installed desktop client.
- *Bash tool.* Shell commands run in a persistent session that keeps its state, which suits starting the test suite.
- *Text editor tool.* Claude views and changes text files while debugging, fixing or improving code.
- *Memory tool.* Information is saved to files under our control and retrieved across conversations, such as a list of known flaky tests.

**Alternative to evaluate.** Claude Managed Agents comes with a built-in toolset that Claude uses autonomously inside a session. Custom tools are added there by a method specific to Managed Agents, so the ticket tool would need its own estimate if we chose that product.